**Question:** We pulled an install off our Claude Enterprise MCP tunnel to make space for a new CA. To put it back, do I create a new tunnel? And can it reuse the CA that was revoked?

**Answer:** No to both. You restore a removed install on the same tunnel by adding the cluster or by adding each host, and a revoked certificate authority (CA) must not be reused.

There's an extra step when the hosts have no first host left. Get new tokens, then set up a Docker Compose host with the same tunnel and routes, skipping **Create a tunnel and its tokens**. Mind the timing too: if the tunnel's other CA also needs replacing, add the install only after that replacement's last step.